**Brandfetch plugin: size of the brand index**

Brandfetch's listing in the Claude marketplace says the plugin is "Backed by Brandfetch's index of 50M+ brands." The figure, more than 50 million brands, is the listing's own claim about the index that stands behind the plugin. The plugin itself brings a brand's logos, colors, fonts, and voice into a conversation with Claude.